**What the local project move transfers**

Claude Desktop's move of a local, folder-based Claude Cowork project to your Claude account transfers the project's name, description, and instructions, including any Google Drive links. A copy of its memory goes too if memory is on for the account. For a project linked to a project in Claude, the description and instructions go into that linked project instead. Folders and files stay on the computer, with nothing uploaded or deleted, and earlier sessions on that computer remain listed under the project in Claude Desktop.